**New tenant admin here. Do I have to switch something on before I can make a key that reads usage across our organizations?**

You do. In Claude for Government, that key is called a tenant usage key (beta), and it depends on a tenant setting. Open the tenant admin portal and follow these steps:

1. Go to **Settings > Config**.
2. Under **Admin Console**, expand **Tenant usage keys**.
3. Turn on its switch.
4. Click **Save changes**.

After saving, you can create the key itself under **Settings > Admin API keys**. If **Tenant usage keys** doesn't appear on the Config page at all, contact your Anthropic representative.